`jwt_lifetime_seconds`, `scope` and `subject` are the optional fields of an `oauth2_jwt_bearer` credential on a Claude Tag Bundle, the type where Claude Tag gets an access token with a signed JWT. In the Claude API's beta Create Bundle Credential request, `jwt_lifetime_seconds` sets how many seconds each JWT is valid, from 1 to 3,600, and defaults to 300. `scope` becomes the JWT's `scope` claim and `subject` becomes its `sub` claim. Null for either sends no such claim. These lines go inside `auth`:

```json
"jwt_lifetime_seconds": 600,
"scope": "read",
"subject": null
```